# How to make a first call to Get Plugin Usage in the Claude API

Get Plugin Usage is the organization analytics endpoint of the Claude API that reports, per plugin, how much it was installed and invoked. Before calling it, confirm that your API key carries the `read:analytics` scope, which the endpoint requires.

**1. Send the request.**

```bash
curl https://api.anthropic.com/v1/organizations/analytics/plugins \
    -H 'anthropic-version: 2026-10-21' \
    -H "Authorization: Bearer $ANTHROPIC_API_KEY"
```

The key travels as a bearer token. The `anthropic-version` header shown here is optional.

**2. Read the rows.** The response body has two top-level fields. The first, `data`, is an array of `AnalyticsPluginActivity` objects. In each one, `plugin_name` holds the plugin's name, and `qualified_plugin_name` adds the marketplace, as in `serena@claude-plugins-official`. Expect null in the qualified name when it isn't known. The field `invocation_count` tells you how many times the plugin was invoked on the requested day.

**3. Follow the cursor.** The second top-level field, `next_page`, is an opaque cursor. Pass it back unchanged in the `page` query parameter to fetch more rows, and stop when it comes back null, which means no results remain.

**4. Break usage out by member if needed.** An ungrouped response doesn't identify people. Add `group_by[]=user_id`, and each row gains a `user_id` field with the tagged user identifier, which has the form `user_...`.

```bash
curl -g "https://api.anthropic.com/v1/organizations/analytics/plugins?group_by[]=user_id" \
    -H 'anthropic-version: 2026-10-21' \
    -H "Authorization: Bearer $ANTHROPIC_API_KEY"
```

Grouped responses paginate through `next_page` in the same way as ungrouped ones.